# Replace, join, append or leave alone: combining values in the Anthropic Ruby SDK

Two values often compete for one slot in a request. The contributor notes (CLAUDE.md) for anthropics/anthropic-sdk-ruby give a different rule for each kind of slot.

| What is combined | Rule |
|---|---|
| Ordinary headers in `Util.normalized_headers` | The last value wins |
| `anthropic-beta` | Values are comma-joined |
| The helper-telemetry header | Appended and de-duplicated as a set |
| Overrides on a request hash | A `nil` deletes the key |
| Parts of a request the caller built | Not merged, hoisted, reordered, validated or dropped |

Last-wins behavior is deliberate: signed headers, a multipart `content-type` and a caller's `authorization` all depend on replacing an earlier value. Within `Util.normalized_headers`, `anthropic-beta` is the single exception. Its flags come from the `betas:` param, from per-endpoint defaults injected by the code generator, and from OAuth, and none may be lost. For hand-written code, the generated `AnthropicBeta::*` constants age better than date literals.

The telemetry header goes through the existing merge helper and must not be overwritten. Internally the SDK compares header names without regard to case, while `Net::HTTP` re-canonicalizes their casing on the wire.

Overrides avoid `Hash#merge` because request hashes and `BaseModel#to_h` keep every key that was ever set. An assigned `nil` would serialize as `null`, which the API does not treat like an omitted key, so hashes are built without the keys that aren't meant to be sent.

For the caller's own input, the SDK transforms only what the API spec specifies, forwards the rest verbatim, and lets the API return an actionable 400. Power users have `extra_body`, `extra_headers` and `extra_query` for sending whatever they need.